GEO/SRA Data Acquisition is a reference document in the nextflow-development skill, which belongs to the bio-research plugin in Anthropic's knowledge-work-plugins repository on GitHub. Its file is `bio-research/skills/nextflow-development/references/geo-sra-acquisition.md`. The document explains how to download raw sequencing data from NCBI GEO/SRA and how to prepare that data so that nf-core pipelines can run on it.